**Am I right that the human approval on the flag-flip tool in the Sentry autofix quickstart is there because outsiders could abuse it?**

That is the reasoning in the quickstart's `CLAUDE.md`. The optional tool lets the agent ask the host server to turn off a LaunchDarkly feature flag while its pull request awaits review. Anyone who can trigger an error can start a Claude Managed Agents session. If the flip went through unapproved, an outsider could switch off a feature by sending bad requests.

The file contrasts this with the normal output of a session. A pull request already has a reviewer in front of it. A flag change has none unless you put one there, which is the job of the approval step before the host calls LaunchDarkly.